The meeting-details-with-events guide in the partner-built Zoom plugin for Claude (GitHub repository anthropics/knowledge-work-plugins) has an app subscribe to four Zoom webhook events, which are notifications Zoom sends to the app's endpoint. Two concern the meeting as a whole and two concern individual participants. The same four names appear both in the guide's flow overview and in its Marketplace portal setup steps:

```
meeting.started
meeting.ended
meeting.participant_joined
meeting.participant_left
```